**Q: On an older Claude Code build, connected through a Claude apps gateway, I kept being told "Please run /login," yet logging in never fixed anything. Was the message wrong?**

It may have been misleading. Before v2.1.273, a 403 on a Claude apps gateway session showed the generic `Please run /login` or `Failed to authenticate` message. A 403 there means the gateway, or the upstream behind it, refused the request, and signing in again didn't clear that refusal.

From v2.1.273 on, Claude Code reports the same situation as `Gateway refused the request`, says that signing in again won't change it, and points you to your gateway administrator, who can look up the request.